**The sandboxed shell's proxy by platform**

The sandboxed shell in Claude Desktop on 3P is the isolated environment where a task's commands, such as `curl`, `pip` and `npm`, execute. On macOS and Windows, those commands follow the pinned key (`egressProxyUrl` or `egressProxyPacUrl`) if one is set, and otherwise the OS proxy settings. A pinned PAC (proxy auto-configuration) script is evaluated per request inside the sandbox. On Linux, the commands use no proxy and connect directly.